An Android developer on a fitness team is wiring purchases into her app. She needs the project's public key for the client SDK, and she would like working code in her language to paste it into. Her teammates on the iPhone and web versions need the same thing.

In the RevenueCat plugin for Claude Code, she types:

```
/rc:apikey
```

The command retrieves the project's public SDK keys and supplies ready-to-use code alongside them. The code comes in Swift, Kotlin, or JavaScript, so she can take the Kotlin version while colleagues who write Swift or JavaScript run the same command and use the code in their own language.